**Which List Agents request fits your platform**

The List Agents call of the Managed Agents beta takes a different host and credential on each of three platforms. All three example requests share the headers `anthropic-version: 2026-10-21` and `anthropic-beta: managed-agents-2026-04-01`. Those two and `anthropic-workspace-id` are listed as optional headers for the endpoint.

**On the Claude API**, call `api.anthropic.com` and present an Anthropic API key as a bearer token.

```bash
curl https://api.anthropic.com/v1/agents \
    -H 'anthropic-version: 2026-10-21' \
    -H 'anthropic-beta: managed-agents-2026-04-01' \
    -H "Authorization: Bearer $ANTHROPIC_API_KEY"
```

**On Claude Platform on AWS**, the host contains the AWS region. The request is signed with AWS SigV4 and carries a session token, and the workspace ID travels in a header.

```bash
curl https://aws-external-anthropic.$AWS_REGION.api.aws/v1/agents \
    -H 'anthropic-version: 2026-10-21' \
    -H 'anthropic-beta: managed-agents-2026-04-01' \
    --aws-sigv4 "aws:amz:$AWS_REGION:aws-external-anthropic" \
    --user "$AWS_ACCESS_KEY_ID:$AWS_SECRET_ACCESS_KEY" \
    -H "x-amz-security-token: $AWS_SESSION_TOKEN" \
    -H "anthropic-workspace-id: $ANTHROPIC_AWS_WORKSPACE_ID"
```

**On Google Cloud (Anthropic managed)**, the project and the workspace ID are both part of the URL path, and gcloud supplies the access token.

```bash
curl https://claude.googleapis.com/v1/projects/$ANTHROPIC_GOOGLE_CLOUD_PROJECT/locations/global/workspaces/$ANTHROPIC_GOOGLE_CLOUD_WORKSPACE_ID/invoke/v1/agents \
    -H 'anthropic-version: 2026-10-21' \
    -H 'anthropic-beta: managed-agents-2026-04-01' \
    -H "Authorization: Bearer $(gcloud auth application-default print-access-token)"
```

When a script moves between platforms, check where the workspace is named. The Claude API example names none, the AWS example uses the `anthropic-workspace-id` header, and the Google Cloud example places it after `workspaces/` in the path. The Claude API and Google Cloud examples both use an `Authorization: Bearer` header, but the first holds an API key and the second a gcloud token.